**Which always-on Claude model accepts extended thinking?**

Among models whose thinking can't be turned off, exactly one takes extended thinking (type `enabled` with `budget_tokens`): Claude Mythos Preview. Its Claude API rejection of the `disabled` type mentions that option, reading `"thinking.type.disabled" is not supported for this model. Thinking defaults to adaptive mode when not specified; use "thinking.type.enabled" with "budget_tokens" for extended thinking.` To get past the error, drop `thinking` from the request. Where speed or spend was the concern, reduce `output_config.effort` as well.